**Where are the preview events in the session history?**

*While streaming a Claude Managed Agents session I saw `event_start` and `event_delta` events. Later I listed the history to rebuild the typing animation and they were gone. Did something get deleted?*

Nothing was deleted, because those two event types are never stored. They belong to event deltas, a beta feature for live previews: `event_start` announces an upcoming event, and `event_delta` carries a piece of its text. Both exist only on the live stream. You won't find them in the session's event history at `GET /v1/sessions/{session_id}/events`, and they are absent from every session thread's event history as well. When you read a past response from history, use the buffered `agent.message` event, which is the authoritative version of the text.